`WKWebViewConfiguration` and `WKUserContentController` are the two objects created in the first step of the iOS WKWebView lifecycle described by the virtual-agent skill of the Zoom plugin for Claude. Step two follows directly and adds user scripts, which serve two purposes: context injection and bridge handlers. Both steps come before message handlers are registered and before the webview controller is shown with the campaign URL.